**Finding out whether a gallery view will work**

Before laying out a gallery of participants, a Zoom Video SDK for Web app can ask two questions: is gallery view possible, and how many videos can be rendered? The Zoom plugin's reference (anthropics/knowledge-work-plugins) answers the first with `isSupportMultipleVideos()` and the second with `getMaxRenderableVideos()`. It also advises degrading gracefully when the first is false, naming mobile Safari and lower-end devices.

```javascript
const stream = client.getMediaStream(); // only after join
const multipleVideosSupported = stream.isSupportMultipleVideos();
const maxRenderable = stream.getMaxRenderableVideos();
```